The `compaction` block normally holds the summary written by threshold compaction, the beta Claude Messages API feature that condenses older context at a token trigger. Its `content` can be `null` when the request defines `tools`. The cause is that the model occasionally calls a tool during the internal summarization step and writes no summary. Setting `instructions` to a prompt that explicitly forbids tool calls prevents the failure. A message thread is the exception, because it doesn't accept `instructions`.